**Can I write the product name once at import and never refresh it?**

*Mapping `product_surface` to a display label.*

Refresh it on each sync. For local sessions (run on users' machines) in the Claude Enterprise Compliance API, `product_surface` comes from the session's most recent activity, so it can change over time. The values are:

- `cowork`: Cowork in Claude Desktop
- `claude_code`: Claude Code
- `claude_science`: Claude Science
- `claude_in_chrome`: the built-in chat in the Claude in Chrome extension
- `office_agents`, alone or with an app suffix such as `office_agents/word`: Claude for Microsoft 365 or a Google add-in
- `null`: the product was not recorded

Coverage of some products is in beta. Pass through any value you don't recognize.